**Detecting a missing file from the JSON response**

Code that needs to know why a Files API call failed should look one level down in the response body. The outer `type` only says `"error"`. The specific kind of failure and a readable `message` sit inside the nested `error` object, and `request_id` sits beside that object at the top level. If the `file_id` is unknown, or belongs to a file the caller has no access to, the Claude API answers with 404 and this inner value:

```json
"type": "not_found_error"
```